**Q: I typed the line to set `API_TIMEOUT_MS` for Claude Code and nothing happened. No message at all. Did it fail?**

Silence is the normal result, because the assignment line prints nothing when it succeeds. To confirm that the variable is set, print it in the same shell where you assigned it.

On macOS, Linux or WSL:

```bash
echo $API_TIMEOUT_MS
```

In Windows PowerShell:

```powershell
echo $env:API_TIMEOUT_MS
```

In Windows CMD:

```batch
echo %API_TIMEOUT_MS%
```

Use the same shell for the check, since a variable assigned at the prompt lasts only for that terminal session. When your value comes back, launch `claude` from that shell.